`"inline_agents": {"type": "disabled"}` inside `workflows` prevents a Claude Managed Agents (beta) dynamic workflow, the program an agent writes to run many agents in phases, from defining agents of its own. It goes in the `multiagent_20261001` block (unavailable on Amazon Bedrock) together with the list of agents the workflow may use:

```
workflows: {"type": "enabled", "predefined_agents": [...], "inline_agents": {"type": "disabled"}}
```

That list must name at least one agent; an empty one makes the request a 400.